Every Monday, Ivan rebuilds a slide that lists what is still open for an office relocation, and coworkers keep asking him where the latest copy is. He would prefer one link that people open.

Claude Tag suits a deliverable that is a page people open, such as a dashboard or a status page. Ivan asks for one in the project's Slack channel:

```text
@Claude build a status page from the open items in this channel and post the link here.
```

Claude publishes it as a web page hosted on claude.ai and posts the link in the thread. When the list changes, Ivan asks for an update in that same thread, and Claude updates the page. He should keep the audience in mind: anyone with access to the Slack channel can open the page.